**Q: I'm a contracts manager, not an attorney, though we have outside counsel. How does the commercial-legal setup classify someone like me?**

You fall under option 2. Part 0 of the cold-start interview in the commercial-legal plugin (anthropics/claude-for-legal) asks who will use the plugin day to day and offers three choices:

1. **Lawyer or legal professional:** an attorney, a paralegal, or legal ops working under attorney oversight.
2. **Non-lawyer with attorney access:** a founder, business lead, contracts manager, or someone in HR or procurement, with an in-house or outside attorney to consult.
3. **Non-lawyer without regular attorney access:** someone handling the work themselves.

Having outside counsel to consult is what separates you from option 3.